On GitHub Actions, a team shipping a game-dialogue generator sees `terraform apply` fail. They had configured Workload Identity Federation, which trades the workflow's identity token for an access token, entirely through the federation environment variables.

Here the Anthropic Terraform provider on the Claude API needs a federation profile instead of those variables. `terraform apply` connects twice: once to plan and once to apply. By default, the API accepts a GitHub Actions identity token only one time. The first connection uses it up, so the second connection depends on the access token that a profile saves.

To fix the workflow, the team saves the identity token to a file and writes a profile naming the rule, service account, organization and token file. The profile goes in the configuration directory as `configs/<name>.json`, and the job sets `ANTHROPIC_PROFILE` to `<name>`.